Code that looks for a tool call to answer can come up with none while a slow job is still going. On the Claude Messages API with async tools, where a call's first `tool_result` says `"running"` and the real result follows, Claude sometimes just tells the user something and stops. It hasn't called a custom tool, and it hasn't called `wait`, so the application owes no answer until a late result is ready to send. The response field that signals this state is `stop_reason`, and its value is `end_turn`.